"Move my dentist appointment to Friday" makes a calendar assistant look up the schedule before it says a word. The developer's timer waits for words, so it logs these Claude API responses as never having produced anything. The measure he wants is time to first visible output: the wait until a person or the application receives something it can use. The first text qualifies, and so does the start of a tool call, which is the model's request for the application to run something such as the schedule lookup.

He changes the timer to stop at whichever of the two arrives first. Thinking tokens don't stop it; when the model thinks first, the first visible output comes only once thinking is done. With that definition, replies that open with a sentence and replies that open with a lookup belong in the same set of timings.